**What happens when a run passes its turn or spend limit**

An agent that goes beyond its `max_turns` or `max_budget_usd` setting in `ClaudeAgentOptions` does not finish normally. The run closes with a terminal error result, and the CLI exits with a non-zero status. For the budget, the stop comes after spend has already exceeded the cap. Code using the Claude Agent SDK for Python learns of the failure through a raised exception that includes the result's subtype, `error_max_turns` or `error_max_budget_usd`. The exception class to catch is `ResultError`.